**Q: I'm comparing Claude Platform on AWS with Claude on Amazon Bedrock for an architecture write-up. As far as I can tell, the dividing line is which company operates the service. Have I read that correctly?**

You have. Anthropic puts the difference as who runs the service. Claude Platform on AWS runs on infrastructure that Anthropic manages. With Claude on Amazon Bedrock, AWS is the data processor.

The name of Claude Platform on AWS can blur this point, because several customer-facing parts do go through AWS: you authenticate with AWS IAM, audit with CloudTrail, and pay on a single AWS invoice. The infrastructure it runs on is still managed by Anthropic. Both options are available to AWS customers.